The Claude widget from Claude for iOS, with its chat, microphone and camera buttons, can be placed in Today View on iOS 18 and above. Swipe right from the Home Screen or Lock Screen to get there, then follow the same steps as for the Home Screen: touch and hold a widget or an empty area, tap Edit, tap Add Widget, search for and select Claude, tap Add Widget, and tap Done. Interactions begun from the widget count toward the usage limit.